`schedule` is the timing object on a scheduled deployment, the Claude Managed Agents beta feature for autonomous recurring sessions. Its three fields are `type`, set to `"cron"`, then a cron `expression` and a `timezone`:

```json
{"type": "cron", "expression": "0 20 * * 5", "timezone": "America/New_York"}
```

Granularity stops at the minute level, so a schedule cannot be expressed in seconds. The C# and Go SDKs capitalize these names as `Schedule`, `Expression` and `Timezone`.